When an agency user signs in or chats with Claude from Excel, Word, or PowerPoint in Claude for Government, the traffic goes to the agency's Claude for Government host. That host is also where Office gets the add-in itself, Claude for Microsoft 365 (early access in Claude for Government). Office knows which host to use because the host is recorded in a small XML file, the add-in's manifest.